**Q: Honestly confused by the two Foundry options in self-hosted Claude Managed Agents. Is `base_url` an add-on to `resource`, or a replacement?**

It's a replacement, so set one or the other and never both. Each applies only when `inference.provider` is `foundry`, and neither has a default value.

`inference.foundry.resource` (`CMA_INFERENCE__FOUNDRY__RESOURCE`) takes the name of your Foundry resource. Calls then go to the default address, with that name filled in:

```
https://<resource>.services.ai.azure.com/anthropic
```

`inference.foundry.base_url` (`CMA_INFERENCE__FOUNDRY__BASE_URL`) is for reaching the resource at some other address, such as a proxy. The URL that you give it ends in `/anthropic`. If you add a proxy to an existing setup, remove `inference.foundry.resource` when you add `inference.foundry.base_url`.